**`expires_in` and `refresh_token_expires_in` as the source of lifetimes**

`expires_in` and `refresh_token_expires_in` report, in seconds, how long the tokens in a Claude Platform OAuth (beta) response remain valid. Whenever a response has them, an app should rely on those numbers instead of the general limits. The limits are ceilings: up to 1 hour for an `access_token` and up to 1 year for a `refresh_token`. That year starts at the code exchange, and refreshing doesn't move its end date.